**Following a request and a webhook through a Zoom meeting system**

A create request enters through an API Gateway and reaches a Meeting Command Service, which relies on an idempotency store (Redis or Postgres), a token broker, the Zoom REST API and an outbox or event bus. A webhook takes another path: signature verification and URL validation, then a queue (Kafka, SQS or Rabbit), projection workers and finally a meeting state store. Beside both paths run a retry worker, a reconciliation poller that pulls over REST and a dead letter reprocessor. The Zoom plugin in anthropics/knowledge-work-plugins calls this layout its Reference Topology.